A greenhouse controller streams Claude's replies and collects each watering command as it arrives. When a stream closes, for whatever reason, the code runs everything it has collected and saves it to the conversation history. One evening it tried to run a command with only half its settings.

The stream itself marks which calls are complete. When streaming structured outputs or strict tool use (tools marked `strict: true`) on Claude Opus 5.6, a tool call with no `content_block_stop` event is unfinished. Don't run it, and don't send it back in a later request. A stream holding such a call can end with an `error` event, so the controller should be ready to handle one.

The developer now tracks `content_block_stop` for each call and discards any call that lacks it. As with other responses, tool calls run only when the stop reason is `tool_use`.